**Q: Which Zoom scopes cover dashboard numbers on CRC ports, client versions and chat?**

Three separate read scopes cover them, according to the granular OAuth scopes reference that ships in the oauth skill of the Zoom plugin in Anthropic's knowledge-work-plugins repository. Get CRC port usage, where CRC stands for Conference Room Connector, uses `dashboard:read:crc_port_usage`. List the client versions uses `dashboard:read:client_versions`, and Get chat metrics uses `dashboard:read:chat`. These are all Zoom Account Dashboards endpoints, and each is listed with an `:admin` variant and a `:master` variant. The `:admin` forms are:

```
dashboard:read:crc_port_usage:admin
dashboard:read:client_versions:admin
dashboard:read:chat:admin
```